Order matters when a host app brings up a Zoom Virtual Agent engagement. Readiness of the Zoom Campaign SDK comes first, registration of event callbacks comes second, and starting or showing the engagement comes after both. According to the virtual-agent skill in the partner-built Zoom plugin for Claude, that last action is performed with `open` or `show`.